**Q: I'm writing my first proposal for the Model Context Protocol. What goes at the very top of the file?**

A: MCP proposals are called SEPs, and SEP-1850 (PR-Based SEP Workflow, a process proposal created 2025-11-20) fixes the opening layout. Start with a heading holding the number and title, then list six header fields:

```markdown
# SEP-{NUMBER}: {Title}

- **Status**: Draft | In-Review | Accepted | Rejected | Withdrawn | Final | Superseded | Dormant
- **Type**: Standards Track | Informational | Process
- **Created**: YYYY-MM-DD
- **Author(s)**: Name <email> (@github-username)
- **Sponsor**: @github-username (or "None" if seeking sponsor)
- **PR**: https://github.com/modelcontextprotocol/specification/pull/{NUMBER}
```

All six are required. Write the creation date year first, and give each author's name, email and GitHub handle. SEP-1850 is Final and preserved as a historical record of the accepted design, so it doesn't reflect changes made after it was finalized.